An office manager is tailoring a plugin to her company and assumes the finished version will carry the company's name, with folders retitled to match. She asks a coworker whether that happens as part of the process.

Under cowork-plugin-customizer, the skill for this task in Anthropic's knowledge-work-plugins repository, it does not. The skill gives Claude a rule marked as important: "Never change the name of the plugin or skill being customized." It then spells out what that covers. Directories are not renamed, files are not renamed, and the plugin and skill name fields stay as they are.

What does change is the content. The skill's workflow replaces template placeholders with real values, updates instructions and workflows, and fills in configuration values such as workspace IDs and project names. The office manager ends up with a plugin adapted to her company's tools under its original name.